**Checklist: what people review, correct and confirm in claude-tag-oncall**

Several outputs of the claude-tag-oncall plugin (Anthropic's claude-tag-plugins repository, for @Claude in Slack) leave a step to a person. This checklist pairs Claude's part with the human part.

**Customer tickets, handled by `incident-investigate`**
- Claude works out the root cause from the customer's own failing case and gives the reporter a plain-language explanation.
- The customer reply and the fix are drafts, and a person sends them.
- Follow-up continues to closure, and unresolved tickets are escalated into the handoff's open items.

**Postmortems, handled by `incident-postmortem`**
- After mitigation, Claude gathers the incident channel, the alert thread and live data into a one-screen postmortem for a reader with zero context. It states what happened, impact with numbers, detection, timeline with durations, why, fix and follow-ups with owners, and includes one before/during/after chart.
- The team's template applies if the oncall memory, the plugin's shared team notes, has one.
- A person edits and publishes the postmortem.
- By default it replaces the investigation status pin as the incident's final pinned post, and corrections are made in place without extra copies. A person can ask to skip the pin. Where the person or the team's conventions keep write-ups elsewhere, it is written there and only a link is posted in the channel.

**Rotation change, handled by `oncall-handoff`**
- Whether scheduled or asked for, the summary is posted directly as the report, and each number links to its source.
- The outgoing oncall corrects it in place.
- The incoming oncall is walked through open items, and their confirmation is noted as an acknowledgement at the top.
- Unattended runs begin with a run-summary block and a per-day chart.